Matching Claude activity against other security logs comes down to who acted, from where, with what client, and when. For a security information and event management (SIEM) system, the Compliance API supplies those values on each `Activity` record in its Activity Feed. The user is identified by `actor.user_id` and `actor.email_address`, the network address by `actor.ip_address`, the client by `actor.user_agent`, and the time by `created_at`. These are the fields to join on.